**`run_in_background`: handing the async choice to Claude**

`run_in_background` is a sample name for an input that a developer adds to a custom tool. It isn't an API parameter. With async tools on the Claude Messages API, it lets Claude choose which calls run asynchronously. If the developer defines it as true or false, a call might look like this:

```json
{ "type": "tool_use", "id": "toolu_01", "name": "run_tests", "input": { "run_in_background": true } }
```

The application reads the input and, when Claude has chosen it, answers with a `tool_result` whose `status` is `"running"`.